Organizations can analyze their Claude usage in aggregate across a range of dates, and can narrow that analysis by directory groups, by the values of a directory attribute, or by product surface. Such an analysis is called a Smart Report. Two kinds of people can start one: organization admins, and delegates, who are members permitted to run reports on a limited scope. Each start appears in the Compliance API activity feed (`GET /v1/compliance/activities`) with a required `report_id` like "insr_01HX...", under the type `claude_insights_report_triggered`.